"How Brex improves code quality and productivity with Claude Code" is an Anthropic article dated October 30, 2025. It is built on conversations with three employees of Brex, the intelligent finance platform: Hércules Gimenes, Software Engineering Lead on the Product AI team; Sumeet Marwaha, Head of Data & Analytics; and Andy Reed, Senior Content Designer. Each described how they use Claude Code, Anthropic's agentic coding solution. The article notes that Brex teams reported 3-4x productivity improvements, a figure that applies to specific tasks.